**Q: My Agent SDK app has a `canUseTool` callback, and I've also configured a `PermissionRequest` hook in Claude Code. I figured the hook runs first and my callback only sees what the hook leaves undecided. Is that the order?**

No, they aren't sequential. When a tool call reaches a permission host, meaning the Agent SDK's `canUseTool` callback or an MCP tool passed with `--permission-prompt-tool`, Claude Code runs `PermissionRequest` hooks alongside that host. Whichever decides first applies.

So if your hook returns an allow or deny before `canUseTool` responds, the hook's decision is the one used. If the callback answers first, its decision applies instead. The same holds for a `claude -p` run that uses `--permission-prompt-tool` as its host.